An IT administrator at a regional logistics company manages the AI tools that her colleagues use. In early October 2026 her director asks what is new in Claude and how it affects both the people who configure it and the people who use it daily. She wants to hear the answer from the team that builds the product.

Anthropic listed a live session for this purpose, the webinar "Claude Rearview Roadmap Review: October 2026." It was scheduled for Oct 22, 2026, from 2:00 to 2:45 PM PT, a 45-minute slot. According to the listing, the Anthropic product team was to look back at what had shipped and explain what each change meant for an organization's admins and users. That covers both halves of the director's question, so the administrator would block out that time on her calendar and join the session live.